The business-pulse skill in Anthropic's small-business plugin gives every section of its one-page report a green, yellow or red status (🟢/🟡/🔴). Claude is told to take the cutoffs for those colors from `reference/thresholds.md`. When a data source returned nothing, the affected metric is marked "n/a" and the gap is noted in the appendix of the report.